**Questions and answers on who does what in MCP 2026-07-28**

These answers apply to revision 2026-07-28 of the Model Context Protocol (MCP) specification, in which a client and a server exchange JSON-RPC requests, responses, and notifications.

*Can a server send the client a JSON-RPC request?*
No. Servers MUST NOT initiate JSON-RPC requests. The counterpart on the other side is that clients do not send JSON-RPC responses.

*A client opened a notification stream with `subscriptions/listen`, and the connection dropped. Who restores it?*
The client does. `subscriptions/listen` is the request a client sends to receive change notifications as a long-lived stream, and the state of that stream is scoped to the request. When the underlying channel is lost, the client re-issues `subscriptions/listen`. This matches the rule above, since a server has no request of its own to send.

*If a later revision adds a message pattern, do transports need to be updated?*
They do not. A message pattern is a way of composing messages into an interaction, and patterns are expressed entirely in terms of requests, responses, and notifications. For that reason MCP transports carry new patterns without changes.

*How does a server get something from the client if it cannot send a request?*
It uses its response. When completing a request calls for sampling, elicitation, or roots, the server answers with an `InputRequiredResult`, and the client retries the request with the matching `inputResponses`.